An escape-room owner who codes on weekends wants a puzzle-testing agent and expects to write a program just to register it. With self-hosted Claude Managed Agents, a Markdown file and one `ant` CLI command are enough for a first agent. The frontmatter of the file carries the name, the model and the tools, and the instruction text follows below it.

He saves this as `quickstart-agent.md`:

```markdown
---
name: Quickstart agent
model: claude-opus-5-6
tools:
  - type: agent_toolset_20260401
---

You are a helpful assistant.
```

Then, from a terminal where `ANTHROPIC_BASE_URL` points to his Compose stack at `http://127.0.0.1:8400` and `ANTHROPIC_API_KEY` holds the server API key, he creates the agent:

```bash
ant apply --yes quickstart-agent.md
```

The agent runs on `claude-opus-5-6` and has the built-in tools, which it may use without asking first. A `404` warning about the organization and workspace appears before the agent is created, and it is expected on his own server.